**Q: What environment does a managed hook in Claude Code run with if a user's plugin has changed variables?**

The sec-default README says an organization-defined hook ignores those changes. Such hooks are ones in managed settings, ones of a plugin managed settings install, and the managed status line and file suggestion commands. The command starts from the environment, and is wrapped in the `CLAUDE_CODE_SHELL_PREFIX`, as they stood before any `$.env.set` write by a person's plugin in this process; a variable that was absent stays absent. A managed HTTP hook's header variables and the time allowed to session-end hooks are read the same way. What an organization's plugin writes still reaches the hook, and so does a value a later settings reload puts in place.